No support or maintenance is implied for this plugin, and it is not an official Anthropic product: it comes as-is within claude-code-playground. Its dependency table reads "None", and there are no third-party notices either. The plugin in question is Replay Theater, a mod that lets Claude Code users review the file edits from Claude's last turn one diff at a time.